The CockroachDB plugin for Claude Code is set up in two steps. First it is installed with this command:

```
claude plugin install cockroachdb
```

Next the user sets five connection environment variables: `COCKROACHDB_HOST`, `COCKROACHDB_PORT`, `COCKROACHDB_USER`, `COCKROACHDB_PASSWORD` and `COCKROACHDB_DATABASE`. The plugin's listing in the Claude plugin marketplace gives these steps in that order, with installation before the connection settings.